**Driving a desktop and a browser for invoice entry**

A team automates invoice entry in an old desktop accounting program and a supplier's website. Their developer expects to write one named entry for every action Claude might take on the screen or web page.

The Claude API's computer use and browser use tools remove that work, because each is a client toolset. A client toolset is a single entry in the request's `tools` parameter that declares a fixed set of member tools. The entry carries no `name`, so he should not add one.

Optional properties are placed at two levels. `cache_control` and `allowed_callers` are accepted on the toolset entry itself. `defer_loading` is set for each member tool. If his code has a helper that attaches a name and top-level options to every tool, the computer use and browser use entries need separate handling.